A wealth advisor's client asks why a company's press release shows two different per-share profit figures, and whether a lower tax bill flattered the result.

An earnings update that follows the earnings-analysis skill's report template, from Anthropic's anthropics/financial-services repository, addresses both points on its one-page Profitability Analysis. That page covers gross margin drivers and trends, operating margin, and below-the-line items such as interest and tax. It also includes an earnings per share (EPS) reconciliation of adjusted versus GAAP figures.

The Margin Analysis table lists gross, operating and net margin over four quarters, with the year-over-year change in basis points. A list of key drivers follows, with positives marked + and negatives marked -:

```
Key Drivers:
+ [Positive driver 1]
+ [Positive driver 2]
- [Negative driver 1]
- [Negative driver 2]
```